A developer who set up the old claude-cookbooks version of the Claude Managed Agents self-hosted sandboxes examples created the environment manually in the Console. In the claude-quickstarts version that manual step is gone, since the environment is defined in a file and created through `ant apply`. A visit to the Console is still needed for one task, which is minting the environment key.